**I do the same PR sweep every morning and a dependency check every week. Can Claude Code do these on a timer?**

Yes, Claude Code can run on a schedule to automate repeating work. Morning PR reviews and weekly dependency audits both fit, as do overnight CI failure analysis and syncing docs after PRs merge.

There are three options. Cloud scheduled tasks run in the cloud and keep going when your computer is off. Desktop scheduled tasks run on your own machine, with direct access to your local files and tools. The `/loop` command repeats a prompt inside a CLI session and is meant for quick polling.